`reference_id` is a value that an Inference hooks AI security server returns with its verdict, and it works as a join key between two sets of records. The server, an HTTPS service that Anthropic calls for Claude Enterprise organizations only, should store each verdict together with this value. Since `inference_hooks_request_denied` activities in the Activity Feed carry the same `reference_id`, denials there can be matched to the corresponding records in the organization's own system.